Several engineers share the agent that answers lift-pass questions for a ski resort. The lead worries that a teammate will someday switch on a shell and forget to require approval for it.

The `default_config` of the `agent_toolset_20260401` entry in Claude Managed Agents (beta) covers that case. In this Python definition, `"enabled": False` turns all built-in tools off, and each entry in `configs` turns one on with its own settings:

```python
tools = [
    {
        "type": "agent_toolset_20260401",
        "default_config": {
            "enabled": False,
            "permission_policy": {"type": "always_ask"},
        },
        "configs": [
            {
                "name": "web_fetch",
                "enabled": True,
                "allowed_domains": ["help.example.com"],
                "permission_policy": {"type": "auto"},
            },
        ],
    },
]
```

Here `web_fetch` is limited to `help.example.com` and runs under `auto`, where the server allows a call, denies it, or pauses for approval. A tool enabled later without its own policy gets `always_ask`, so its calls wait for approval.